**Porting our curl script for Claude usage analytics to Ruby, maybe PHP later. Do I still hand-roll the beta header and the paging loop?**

You can drop both. For the Usage and Cost Analytics API (beta), the SDKs and the `ant` CLI send the beta header and fetch later pages for you. In the Ruby SDK, iterate with `auto_paging_each`. In the PHP SDK, use `pagingEachItem()`.

The manual work belongs to curl alone. Every curl request must carry `anthropic-beta: analytics-usage-cost-2026-08-24`, including requests for later pages, and curl needs `--globoff` because parameter names such as `group_by[]` contain square brackets:

```bash
curl --globoff \
  -H "x-api-key: $ANTHROPIC_API_KEY" \
  -H "anthropic-beta: analytics-usage-cost-2026-08-24" \
  "https://api.anthropic.com/v1/organizations/analytics/usage?starting_at=$START&group_by[]=model"
```